# Worked example: bringing an existing RBAC Group under Terraform

Suppose an administrator created an RBAC (role-based access control) Group named "Engineering" in the Anthropic organization's admin settings, and the team now wants it represented in Terraform. The Anthropic Terraform provider (`anthropics/anthropic`, in public beta) supports importing such a group into its `anthropic_rbac_group` resource.

The team writes a resource block for the group:

```terraform
resource "anthropic_rbac_group" "example_rbac_group" {
  name = "Engineering"
}
```

Import works by the group's ID, so the team runs `terraform import` and substitutes the real ID for the placeholder:

```shell
terraform import anthropic_rbac_group.example_rbac_group '<rbac_group_id>'
```

Five read-only attributes describe the group on this resource. `id` is the ID of the RBAC Group. `created_at` and `updated_at` are strings holding RFC 3339 timestamps, the first for when the group was created and the second for when it was last updated. The remaining two are `source_type` and `role_ids`.

For this group, `source_type` reads `"direct"`, the value for groups created directly, such as in the organization's admin settings. Had the identity provider provisioned the group instead, the value would be `"scim"`. Those are the two available values of this String attribute, which records how the group was created.

The team next looks at `role_ids`, a List of String with the RBAC Role IDs attached to the group. It can be read but not set: role attachment is read-only on this API. To attach a role to "Engineering", the administrator goes back to the admin settings, where role attachment is managed.